**Scope of Anthropic's consumer model-training policy**

The Anthropic Privacy Center article titled "Is my data used for model training?" describes how Anthropic treats data from its consumer products, such as Claude Free, Claude Pro and Claude Max. Its scope extends to Claude Code whenever the account running it belongs to one of those plans. Commercial products, such as Claude for Work and the Anthropic API, fall outside this article, and Anthropic covers them in a separate Privacy Center article.